Nate Parrott, a product designer at Anthropic, opens the list of best practices in his July 24, 2026 article on Claude Design with the advice to do the thinking before prompting. Claude Design is Anthropic's beta tool for making visual work such as prototypes and slide decks with Claude. Parrott works out what he wants while away from the computer and tells Claude up front. He sometimes dictates prompts with the voice button in Claude Design, sometimes types them in the Notes app on his phone from the couch, and sometimes records a voice note on a walk and pastes the transcript later.